A real-estate listing generator was tuned months ago on Claude Fable 5.1: the team picked a reasoning depth, recorded cost and response time, and wrote prompts around that model's habits. Now the developer is about to change the model name to `claude-fable-5-2` and ship.

The migration to Claude Fable 5.2 includes more than the rename. Re-run the effort sweep, meaning a comparison of effort levels, on the product's own evals; effort controls how deeply the model thinks. Re-baseline cost and latency. Then review the system prompts, skills, and other instructions carried over from earlier models.

The old numbers are stale for concrete reasons. Claude Fable 5.2 costs $8 and $40 USD per million input and output tokens, against $10 and $50 on Claude Fable 5.1. In Anthropic's testing, lines asking for less thinking didn't stop Claude Fable 5.2 from thinking at `medium` effort and above.